**Our office IP changed overnight. Could I, as owner, still get into Claude to fix the allowlist?**

Only if the optional way back in is enabled. Under IP allowlisting (beta), organization admins and Claude Enterprise owners get no exemption: from a disallowed address they are blocked like any other member. The safeguard is a checkbox, which Anthropic recommends selecting. In the Claude Console it reads **Allow admins to access this settings page from any IP address**, and in claude.ai it reads **Allow owners to access this settings page from any IP address**. With it selected, you can reach the allowlist settings from the new address and add it, but you can't reach anything else in the organization from there.